The zoom-video-sdk-flutter skill in the partner-built Zoom plugin (GitHub repository anthropics/knowledge-work-plugins) lays out the lifecycle of a Zoom Video SDK session in a Flutter app as five stages in a fixed order:

```
init -> joinSession -> media/control -> leave -> cleanup
```

It attaches this sequence to its Lifecycle Workflow document, `concepts/lifecycle-workflow.md`, which is the first entry in the skill's Quick Links list.